The sandboxed container in Claude Managed Agents is the place where an agent's tools execute. Anthropic provisions it per session, a session being one run of the agent. Three runs of the same agent are therefore three sessions, each with a container provisioned for it. The exception is an environment of the `self_hosted` kind: there, tools execute on a worker that belongs to the developer, and the Anthropic-provisioned container is not where they run.